Prompt auditing means reviewing a system prompt for patterns aimed at an older model and removing them. Anthropic applied it to prompts written for Claude Opus 4.8 and ran them on Claude Opus 5 in its support-desk evaluation of 44 tickets in August 2026. The audited prompts cost 14% less per ticket than the unaudited ones. Claude Opus 5 resolved 97% of tickets correctly after the audit, against 92% before, and the 95% confidence interval on that gain is 3 to 8 points.